Existing sandboxes that stop working, followed by lost `/workspace` files once they are replaced, are the price of a late network decision in self-hosted Claude Managed Agents on Kubernetes. It happens whenever the sandbox network mode moves to or from `closed` or `gateway`. A new install can begin on the egress gateway directly: with no sandboxes installed, run the final `helm` command of the gateway's setup steps as `install` rather than `upgrade`. The value to settle ahead of real sessions is `egress.mode` in `cma-values.yaml`.